With an hour left at a hackathon, a pair building a bus-arrival display want a Claude coding assistant defined in one short request from the terminal. It will only work on their scripts and has no need for the web.

A minimal Claude Managed Agents (beta) agent takes a `name`, a `model` and a `tools` list, sent to `POST /v1/agents`:

```bash
curl -X POST https://api.anthropic.com/v1/agents \
  -H "Content-Type: application/json" \
  -H "x-api-key: $ANTHROPIC_API_KEY" \
  -H "anthropic-version: 2026-10-21" \
  -H "anthropic-beta: managed-agents-2026-04-01" \
  -d '{
    "name": "Coding Assistant",
    "model": "claude-opus-5-6",
    "tools": [
      {
        "type": "agent_toolset_20260401",
        "default_config": { "permission_policy": { "type": "auto" } },
        "configs": [
          { "name": "web_fetch", "enabled": false },
          { "name": "web_search", "enabled": false }
        ]
      }
    ]
  }'
# -> { "id": "agent_abc123", ... }
```

The returned ID is what they pass when starting a session. Both web tools are off in this definition. The `auto` permission policy lets a tool call pause for approval: they should answer `deny` when nobody is watching, and never approve every paused call.